A Claude Enterprise MCP tunnel release is cleared for deployment only when all three of its artifacts pass cosign's signature and provenance checks: the Helm chart, `tunnel-gateway` and `tunnel-client`. Each pass makes the verification script print one `Verified` line, so the count to look for is three. Deploy by the digests that passed, and copy the release to your private registry if you use one. At two lines or fewer, stop and look for the fix under Verification fails.